**Can Recruiter BFF nudge me on a schedule, or even run my whole job search automatically?**

Reminders and scheduled job scans are both covered by job-search-automation, a skill in the Recruiter BFF plugin for Claude. It's used when you say things like "remind me," "check in with me on Mondays," or "set up reminders." On full automation, the plugin's listing makes a narrower claim: the skill "explains what a fully automatic job search would take." What it's described as setting up is the reminders and the scheduled scans.